**Q: I've got click events firing in my recorder, but what should I actually save for each click so Claude can use the demonstration later?**

Anthropic's May 13, 2026 article "Best practices for computer and browser use with Claude" recommends two additions for every recorded click. One is a human-readable description, generated from aria-labels, text content, or a quick Claude call. The other is a visual marker drawn on the screenshot at the click position. Its sample handler builds a `WorkflowStep` (one recorded action) holding the action, selector, coordinates, URL, description, timestamp and viewport dimensions, then attaches the annotated screenshot:

```python
def on_click(event):
    step = WorkflowStep(
        action="click",
        selector=generate_selector(event.target),
        coordinates={"x": event.client_x, "y": event.client_y},
        url=current_url(),
        description=generate_description(event.target),
        timestamp=now(),
        viewport_dimensions=get_viewport_size(),
    )
    # Annotate screenshot with a circle at the click position
    screenshot = capture_screenshot()
    step.screenshot = annotate_with_circle(screenshot, event.client_x, event.client_y)
    workflow_steps.append(step)
```